Halfway through an afternoon of refactoring in Claude Code, Aisha decides she wants Claude to use a helper server her teammate wrote. Her session is still open, and she is unsure of the order of steps or whether she must connect by hand afterward.

The helper is an MCP (Model Context Protocol) server, a program that gives Claude additional tools. Adding one to Claude Code follows three steps. First, Aisha stops any running Claude Code session. Second, she runs the add command with a server name and the command that starts the server:

```bash
claude mcp add documents uv run main.py
```

Third, she restarts Claude Code. No manual connection step follows, because Claude Code connects to the newly added server automatically on restart.